A furniture maker runs its software on Microsoft Foundry, while a company it just acquired builds on Google Cloud. Both groups want an assembly-help agent that stays on approved websites, and the lead developer needs to know whether the same control exists in both places.

It does. Restricting web search and web fetch domains in Claude Managed Agents is listed as stable on Microsoft Foundry and on Claude Models on Google Cloud, in both its Anthropic managed and Google managed forms. It is also stable on the Claude API and on Claude Platform on AWS. The feature uses the beta header `managed-agents-2026-04-01`.

The control itself is a list on the `web_search` or `web_fetch` entry of the agent toolset's `configs`: `allowed_domains` for the only hosts a tool may reach, or `blocked_domains` for hosts it may never reach.